The Affinity MCP server links Claude with the Affinity by Canva desktop app, and its Claude marketplace listing gives three key capabilities. First, it automates repetitive tasks, with naming layers and batch image edits as the examples. Second, it builds new tools and workflows with custom dialogs directly in Affinity. Third, it saves a user's favourite workflows as reusable scripts in Affinity's Scripting panel.